A platform engineer named Adaeze works at a retailer that reaches Claude through Amazon Bedrock. She wants to copy the approach from a course on testing prompts into her company's setup and needs to know which parts will carry over.

In the Claude Academy course "Introduction to Evals", the code calls the Claude API. The course teaches evals, which are tests on your own cases that give you a number to decide from. One lesson has a platform limit that affects her: "Evals in production" uses the Batch API, and the Batch API isn't available on Amazon Bedrock. It also isn't available on Claude Models on Google Cloud (Google managed). Adaeze cannot run the Batch API part of that lesson on either platform. To build her own eval as the course describes, she needs a Claude Console account and an API key.